# Design note: choosing and validating `tab_id` values

**Context.** The Claude API's browser use tool (`browser_toolset_20260801`) is a client toolset, so the browser runs in our application. Claude addresses tabs by `tab_id`, and we are the authority on which tabs exist. We describe them in a `browser_state` content block. The API renders that block's `tabs`, plus download entries in `state_changes`, into text, and Claude reads the text, not the block.

**Identifier scheme.** The application assigns the values, and any stable string is acceptable. The automation library's page identifier would work, as would a counter. We chose a counter that only increases (`tab-1`, `tab-2`, and so on). An identifier must not be reused while an earlier result still lists a tab under it as open, and a counter that never repeats meets that rule without extra bookkeeping.

**Outbound limits.** The API enforces these on every block:

| Item | Limit |
| --- | --- |
| `tab_id`, `title`, `url` | At most 4,096 characters each |
| `tab_id` | Non-empty |
| Characters in all three | No control characters (including newlines), no Unicode line or paragraph separators |
| Tabs per block | At most 100 |
| State changes per block | At most 200 |

Counter values satisfy the string rules easily. Titles and URLs come from pages, so they need checks.

**Inbound validation.** The string rules also cover the `tab_id` that Claude passes to `switch_tab` and `close_tab`, because the API places that value in the result text. Our handler checks the argument first. If it is empty, too long, or contains a forbidden character, the handler returns an error result with `is_error: true` instead of a `browser_state` block.